**Claude answers questions but produces no spreadsheet**

A youth football coach asks Claude to turn his season's fixtures into a spreadsheet he can edit. Yesterday a similar request returned a finished file. Today Claude discusses the schedule with him, yet no file arrives, and it doesn't run code to total the travel distances either.

The difference is the kind of chat he opened: today's is an incognito chat. Incognito chats still work in the unified Claude experience, where chat and Claude Cowork share one conversation, but Claude can't create files or run code in them. To get the spreadsheet, he should make the request in a regular conversation.

The unified experience is available on Pro, Max, and Ultra plans on web, desktop, and mobile, and on Team and Enterprise plans where **Chat and Cowork unified** is turned on.